Changing a tool's schema partway through a Claude API conversation is possible without editing `tools` or invalidating the prompt cache. The same holds for adding a new tool or upgrading a server tool to a newer version. Put a `tool_addition` block in a mid-conversation system message, and give it the complete definition:

```
tool: {"type": "tool_definition", "definition": {...}}
```

This feature is in beta and needs the `inline-tools-2026-09-15` header, which also enables adding and removing tools by reference.